**Estimated token count and thinking titles as live signals (both beta)**

The estimated token count and thinking titles are two beta Claude API features for displaying activity while Claude thinks. A streamed estimated token count shows progress. Thinking titles, requested in place of summaries, show what Claude is working on. They matter on Claude Opus 5.6 and Claude Sonnet 5.6, where each thinking summary reaches the stream only once the reasoning has ended. No request setting makes the summary come sooner, so the client should keep the stream open until it arrives.